A Claude for Work account, also called a Work account, is an account associated with an organization's Claude for Work plan. That plan is either the Team plan or the Enterprise plan. Claude for Work is one of Anthropic's commercial products. The organization's designated Primary Owner manages the Work account and all data associated with it, and the organization determines which Claude services and features the account can access.